**Q: Resuming just continues the same answer, so I only pay for the new output, correct?**

That leaves out part of the bill. In Resumable Messages, the Claude API beta (header `resumption-2026-10-08`) for continuing a paused assistant turn with a resumption token, every resuming request counts the output that the turn already produced as input. If a long guide pauses twice, the second request counts the first portion as input, and the third request counts the earlier output again. This raises the cost of the turn. The API also bills each request that it serves, retries included, so set a budget for the turn before you start resuming.